`input_schema` describes the arguments of a Claude API tool, and under strict tool use (`strict: true` on the tool definition) it is the schema that Claude's tool inputs are held to. It is written in standard JSON Schema format, but some limitations apply, because strict tool use supports a subset of JSON Schema. Keywords that appear in a working strict `get_weather` tool include `type`, `properties`, `enum`, `description`, `required`, and `additionalProperties`.